**`user_input` in `web_fetch.url_sources`**

`user_input` is one of the read-only attributes of `url_sources`, the object in the `web_fetch` tool config of the `anthropic_beta_agent` data source in the Anthropic Terraform provider (public beta). It says whether URLs in the text of user messages may be fetched by the Claude Managed Agents agent. When not set, the attribute is null, which allows those URLs.

```
tools.agent_toolset_20260401.configs.web_fetch.url_sources.user_input
```